**Briefing for team leads: communication habits for a Claude Code rollout**

*Background.* "Avoiding common challenges to adoption" is Chapter 5 of Anthropic's guide on scaling agentic coding across an organization. It recommends three things for a Claude Code rollout: staying out of the "do everything" trap (assigning massive, unbounded tasks), overcoming the context gap (vague descriptions that give the AI nothing to work with), and prioritizing prompt engineering. This briefing covers habits from the latter two.

*Error reports.* When debugging with Claude Code, developers should supply the full error message, the stack trace and the specific action that triggered the problem. The guide suggests pasting terminal output, browser console errors or IDE error panels straight into the session. Reports should also document the environment, meaning the operating system, language versions, framework details and relevant dependencies.

*Requests.* The guide asks for specific technical language in place of vague terms. "Make it faster" becomes "optimize the database query to reduce response time from 2 seconds to under 500ms" or "implement caching to reduce API calls." Concrete examples and constraints, such as an existing API pattern or a style guide, give clearer direction than abstract requirements.

*Feedback.* Comments on Claude Code's output should name the defect and the fix. The guide contrasts "fix the validation" with "The error handling is too generic—add specific validation for email format and password length," and says the second guides better improvements.

*Context management.* Developers need to understand which information Claude Code retains within a session and which must be re-stated. The guide advises referencing previous work explicitly, and its sample prompt is "Using the authentication middleware from earlier, now add role-based permissions."